Residents of an apartment-newsletter app complained that the Friday bulletin was too long, so its developer edited the agent's instructions on Monday. Friday's bulletin came out in the old style, as if the edit had never been saved.

The edit was saved, but the recurring job never picked it up. In Claude Managed Agents (beta, `managed-agents-2026-04-01`), a scheduled deployment starts sessions for an agent on a cron schedule, and it keeps its agent version even when the agent changes. Deployment run records, written for each trigger attempt, show the version involved:

```json
"agent": { "type": "agent", "id": "agent_01ghi789", "version": 3 }
```

To move the deployment to the agent's latest version, the developer updates the deployment and passes the same agent ID in the `agent` field. The ID is unchanged, yet this update is what advances the version. Later edits to the agent need the same deployment update.